**Q: I have a lot of sub-transactions in TRES Finance and no idea which rollup rules to set up. Can the Claude Code plugin work that out from my data?**

Yes, that is the job of `tres-rollup-rules`, a skill in the TRES Finance plugin for Claude Code. It discovers rollup rules from the data itself. First it aggregates sub-transactions by (wallet, asset, platform, direction), then it drills into the filters that discriminate among them. Each candidate rule is validated against real transactions through a gate, the companion skill `tres-rollup-review`. You then get an HTML report and a numbered proposal table, and the skill creates the rules you approve. Those rules are open-ended by default. The same skill also lists and deletes rollup rules through the TRES MCP GraphQL API.